A platform engineer at a nonprofit is flattening a requester's spending details into a single row for a weekly report. Three columns print as unreadable blobs because she treated them as plain text.

Those three are nested objects inside `spend_summary`, the spending overview in responses from the Claude API's List Spend Limit Increase Requests endpoint, `GET /v1/organizations/spend_limit_increase_requests`. The example response shows them as follows:

```json
{
  "auto_raise": {
    "expires_at": "2019-12-27T18:11:19.117Z",
    "reverts_to": {
      "amount": "50000",
      "type": "amount"
    },
    "spend_limit_increase_request_id": "spend_limit_increase_request_id"
  },
  "scope": {
    "type": "user",
    "user_id": "user_01WxYzAbCdEfGhJkMnPqRsTu"
  },
  "source": {
    "type": "user",
    "user_id": "user_01WxYzAbCdEfGhJkMnPqRsTu"
  }
}
```

`auto_raise` holds `expires_at`, `reverts_to` and `spend_limit_increase_request_id`, and `reverts_to` is itself an object with `amount` and `type`. Both `scope` and `source` appear with `type` `"user"` and a `user_id`. She gives each inner field its own column, going two levels down for `auto_raise.reverts_to.amount`.